**My TypeScript app crashes on `new AnthropicAws()` and there's zero network traffic. Is the service down?**

An outage is not the explanation when nothing was sent. The Claude Platform on AWS SDK client throws at construction time if the AWS region or the workspace ID is missing, and that happens before any request leaves your process.

```typescript
import AnthropicAws from "@anthropic-ai/aws-sdk";

const client = new AnthropicAws(); // throws here without region or workspace ID
```

Confirm that `AWS_REGION` and `ANTHROPIC_AWS_WORKSPACE_ID` are both set in the environment the app really runs in, or pass the values as constructor arguments. Neither has a default. The `ant` CLI behaves differently: a missing workspace ID doesn't throw there, so verify it with `ant auth status`.